**`ark_email_sample.png`: the structured-extraction demo**

`ark_email_sample.png` is the sample image that the Claude Cookbook LlamaIndex multi-modal notebook (Python, March 8, 2024) uses to demonstrate pulling typed stock-trade data from a picture. An `AnthropicMultiModal` LLM running inside a `MultiModalLLMCompletionProgram` read it after a prompt that asked for just one fund. The run extracted the fund ARKK with a Buy of TSLA, including the integer `shares_traded` value 93664 and the float `percent_of_total_etf` value 0.2453.

```python
from llama_index.core import SimpleDirectoryReader

image_documents = SimpleDirectoryReader(input_files=["ark_email_sample.png"]).load_data()
```